**"adaptive" or "enabled": how do I choose?**

*Examples online show both as the `type` for Claude's extended thinking, and I can't tell whether it's a matter of taste.*

The model decides it. In the Claude API, Fable / Mythos 5/5.1/5.2, Opus 4.6 and later, and Sonnet 4.6 and later use adaptive thinking. Older models use the `enabled` form, which carries a token budget for thinking. As TypeScript request fields:

```typescript
// Fable / Mythos 5/5.1/5.2, Opus 4.6+, Sonnet 4.6+
thinking: { type: "adaptive" },

// Older models
max_tokens: 16000,
thinking: { type: "enabled", budget_tokens: 4000 },
```

The budget has two limits: it must be at least 1024, and it must be less than `max_tokens`. The 4000 above satisfies both against a `max_tokens` of 16000.